The MCP events beta gives Claude Code the ability to subscribe to events from Model Context Protocol (MCP) servers. Subscription works with servers that offer events. Once an event arrives, Claude can act on it. The Claude changelog entry of December 15, 2026, which announced the beta, gives a build finishing as its example of such an event.